# Worked example: scoring three Claude models on Meridian's reports

Meridian is a fictional engineering consultancy in Claude Academy's introduction to evals. Every month it receives 50 project reports in Markdown, and a single prompt extracts three fields from each: project ID, schedule status, and top risk. The open question is which Claude model should run that prompt.

**The floor.** An accuracy floor is the share of cases a model must get right to be shipped. Each wrong answer costs Meridian about 5 minutes of checking by hand, and its engineers have room for 5 checks a month. That tolerates 5 misses in 50, or 10%, so the floor is 90%.

**The scoring rule.** A script demands exact matches on project ID and schedule status. It allows slight wording differences in the top risk, because that field is a sentence. A report counts as completed only with all three fields correct.

**The results.** The set held 30 typical reports, 10 multi-project reports, and 10 without a risk section. The demo was recorded in August 2026:

| Model | Typical | Multi-project | Missing risk | Overall |
|---|---|---|---|---|
| Claude Haiku 4.5 | 90% | 100% | 50% | 84% |
| Claude Sonnet 5 | 100% | 100% | 100% | 100% |
| Claude Opus 5 | 100% | 100% | 100% | 100% |

**Reading the table.** Haiku 4.5 completed 27 of 30 typical reports, 10 of 10 multi-project reports, and 5 of 10 missing-risk reports, for 42 of 50. At 84% it fell below the floor. Sonnet 5 and Opus 5 both completed 50 of 50 and went on to the cost comparison. These figures hold for this task and this prompt, and newer models will give different results.